**Q: My understanding is that Anthropic's private equity deal-sourcing skill looks for prior contact before it writes any emails. Is that the right order?**

Yes. The deal-sourcing skill, part of the private-equity plugin in anthropics/financial-services, follows a 3-step sourcing pipeline, and the relationship check sits in the middle. Step 1 is Discover Companies, where Claude researches potential targets against the user's criteria. Step 2 is CRM Check, which happens before outreach and asks whether the company or founder already exists in the firm's CRM, its record of contacts and relationships. Step 3 is Draft Founder Outreach, where Claude writes personalized cold emails to founders or CEOs.